A script that needs the error wording a user saw in Claude Code, for example `"API Error: Rate limit reached"`, can take it from the input of a `StopFailure` hook, the handler that runs after an API error ends a turn. The text is found in the optional `last_assistant_message` field. Despite its name, the field does not contain a reply from Claude on this event. Only on `Stop` and `SubagentStop` does the same field hold Claude's conversational output.